**Screen-level workarounds in the build-connector skill**

The build-connector skill in Anthropic's Small Business plugin marks it as bad practice to build a screen-level workaround, meaning automation that drives a tool's web interface, because it is more automatic than a weekly export. Its good example explains the weakness and proposes the export:

```
I could automate this by driving their web interface, but it'd break any time
they change the page and you'd get no warning.

Can you export the CSV once a week instead? Less clever, still working next
year.
```